**`--load-steps` (MCP Inspector CLI)**

`--load-steps <list>` takes a comma-separated list of load levels and makes an MCP Inspector `--load` run execute one stage for each of them. By default a level is a concurrency, meaning the number of calls in flight. This command loads the `search` tool at concurrency 10, then 25, then 50, then 100, holding each level for 30 seconds:

```bash
mcp-inspector --cli <server> --method tools/call --tool-name search \
  --tool-arg query=mcp --load --load-steps 10,25,50,100 --load-step-duration 30
```